**Half our traffic hits a cache of earlier lookups and half needs a live search. Can Claude's Messages API cite documents in both situations?**

Yes, because the Messages API takes `search_result` blocks (citable pieces of your own content) by two routes, and they match your two cases.

For the live half, define a custom tool and return the blocks in its tool result. The tool fetches content at runtime, which is how you build a dynamic RAG (Retrieval-Augmented Generation) application.

For the cached half, skip the tool and put the blocks straight into the user message as top-level content. This route suits pre-fetched or cached material.

With citations enabled, either route produces cited answers. The choice of two routes is specific to the Messages API: Managed Agents accepts these blocks only in tool results.